**`type()` no longer exists on one-value Java classes**

`type()` used to return a single-member enum on classes such as `BetaManagedAgentsAgentMessageEvent`, part of beta Managed Agents. Claude Java SDK v3 (API version `2026-10-21`) removes that accessor for required one-value fields, and `_type()` returns a `com.anthropic.core.JsonValue` instead:

```java
// Before
if (message.type().equals(BetaManagedAgentsAgentMessageEvent.Type.AGENT_MESSAGE)) {}

// After
if (message._type().equals(JsonValue.from("agent.message"))) {}
```

A union's `is*()` methods, `as*()` methods, and visitor are unchanged and still tell its variants apart.